**Worked example: collecting a generated file when web search is also enabled (Go SDK)**

Suppose a Go program calls the Claude API with web search and code execution together, asking for research followed by a written file. Both tools are server-executed, so the program's task is to read result blocks from the response.

Adding web search changes what can appear. A tool may name code execution in its `AllowedCallers`, which `web_search_20260209` and later do by default. Execution output can then arrive as a `CodeExecutionToolResultBlock` in place of a `BashCodeExecutionToolResultBlock`. The alternative block keeps `Content.ReturnCode` and `Content.Stderr`, while `Content.Stdout` is present only if the result is not encrypted. The program therefore accepts both shapes.

File references sit in the nested list `b.Content.Content`, where each entry represents a file Claude wrote and carries a single `FileID`.

```go
var fileIDs []string
for _, block := range response.Content {
    switch b := block.AsAny().(type) {
    case anthropic.BashCodeExecutionToolResultBlock:
        if b.Content.Type != "bash_code_execution_result" {
            fmt.Println("error:", b.Content.ErrorCode)
            continue
        }
        for _, output := range b.Content.Content {
            fileIDs = append(fileIDs, output.FileID)
        }
    case anthropic.CodeExecutionToolResultBlock:
        for _, output := range b.Content.Content {
            fileIDs = append(fileIDs, output.FileID)
        }
    }
}
```

Each collected ID is then passed to `client.Files.Download(ctx, id, anthropic.FileDownloadParams{})`. That call returns an `*http.Response`, so the program copies `file.Body` to a local file with `io.Copy` and closes the body afterward.